Receiving `claude_plugin_security_scan_completed` on the Compliance API Activity Feed means that a plugin content scan in a Claude Enterprise organization ended with `status: completed`. It does not imply a favorable result, because the event is emitted whatever the scan's `assessment` is. Scans that end as `errored` fall outside it entirely and emit no event at all.